**Stytch plugin (Claude marketplace)**

Stytch is a plugin listed in the Claude marketplace under the tagline "Manage your Stytch Project." It provides the Stytch MCP Server, which, according to the listing, enables AI assistants to programmatically manage a Stytch Project. The listing names Redirect URLs and Email Templates as examples of what can be managed, followed by "and more." Its 21 tools cover projects, Redirect URLs, public tokens, secrets, Email Templates, password strength configuration and SDK configuration.